Verdicts, timestamps, request identifiers and similar activity metadata, together with the hook configuration, are kept when a Claude Enterprise organization has its AI security server allow or deny governed requests. The system doing the routing makes no copy of its own of prompts or responses. That content is still stored by the Claude product in use, following the product's data retention rules regardless of whether hooks are on. On claude.ai, for instance, a blocked message remains in its conversation. The routing system described here is Inference hooks.